**Design note: where extended thinking belongs in a compliance review app built on Claude**

*Background.* Extended thinking means that Claude produces internal reasoning tokens, commonly called a chain of thought, and only then delivers its answer. On Claude Opus 5 it takes the form of adaptive thinking.

*Proposal.* Turn adaptive thinking on for the auto-review call, which is the call that reviews a report. In production, thinking is what separates an agent that reports problems one at a time from an agent that connects them. Reasoning across report sections lets the agent catch conflicts such as a wind load spec in section three that disagrees with the material spec in another part of the same document.

*Visibility.* The reasoning can appear in the API response next to the final text. On Claude Opus 5, the auto-review call gets it by including the display setting in its `thinking` parameter, shown here as a Python SDK argument to `client.messages.create`:

```python
thinking={"type": "adaptive", "display": "summarized"}
```

*Where to skip it.* Other calls in such an app may be simpler, for example sorting a report into a category, extracting a field, or producing boilerplate text. Simple classification, extraction and boilerplate are the tasks for which extended thinking should be skipped. The results do not get better, while latency and token cost go up.